**A default model picked with `/model` is gone in the next session**

You choose a default model in Claude Code with `/model`, it works until you exit, and the next session has forgotten it. One cause is that Claude Code had nowhere to store the choice. Choices saved for new sessions go into the user settings file, so that file has to be writable by you. A copy produced by another tool, or a link to a read-only copy, can block the write. Two fixes exist: define the key in whatever tool produces the file, or replace `~/.claude/settings.json` with a version that you're able to write to.